**Q: What shipped in Claude Code 0.2.54?**

Version 0.2.54 of Claude Code, Anthropic's agentic coding tool for the terminal, brought three changes. First, it added a shortcut for Memory: starting a message with the '#' character quickly added to Memory. Second, it let users press ctrl+r to see the full output of long tool results. Third, it added support for the MCP SSE transport. MCP SSE support was extended in a later release, 0.2.106, which allowed MCP SSE server configs to specify custom headers.